**`clear_at` unavailable: what replaces it**

`clear_at: "next_user_message"` makes a Claude API system message clear itself after one turn, and it depends on the beta header `mid-conversation-system-clear-at-2026-08-21`. A request without the header sends the reminder as an ordinary system message, which then stays where it was added:

```json
{
  "role": "system",
  "content": "Keep this reply under five sentences."
}
```

Such a message never clears, so each additional one adds to the pile. If the model takes no system messages at all, write the reminder as a text block in the user message.